Sofia deploys the Claude apps gateway in a data center where outbound traffic must leave through a forward proxy. The identity provider (IdP) is hosted outside, and she needs the gateway's own calls to it to take that route.

The `use_proxy` field in the `oidc` block of `gateway.yaml` governs this. It sends the gateway's IdP requests through the forward proxy named in the `HTTPS_PROXY` or `HTTP_PROXY` environment variable, and it honors `NO_PROXY`. She sets the variable in the gateway's environment and adds:

```yaml
oidc:
  use_proxy: true
```

A team whose IdP is reachable on the internal network can write `use_proxy: false`, which keeps those requests direct. The field requires v2.1.227 or later, so Sofia checks the gateway's version first.